A fantasy football app writes lineup advice from a C# service, and each league picks its Claude model in a config file. The request never sets the `Thinking` property of `MessageCreateParams`, yet some leagues get advice that was reasoned through first and others do not.

What an unset `Thinking` means in the Anthropic C# SDK depends on the model:

- Claude Opus 4.7 and Claude Opus 4.8: omitting it meant no thinking.
- Claude Opus 5: thinking is on by default, so omitting it runs adaptive thinking, the mode in which Claude decides when and how much to think.
- Claude Opus 5.5, Claude Opus 5.6 and Claude Sonnet 5.6: thinking is always on.

On Opus 5, Opus 5.5, Opus 5.6 and Sonnet 5.6, sending `ThinkingConfigAdaptive` is equivalent to leaving `Thinking` out. Leagues on Opus 4.7 or 4.8 need `ThinkingConfigAdaptive` set explicitly to get reasoning.